**An app that runs on two platforms and needs a second attempt after refusals**

Consider an application that sends some traffic to the Claude API and some to Claude on Microsoft Foundry. For the Claude API traffic, it can set `fallbacks` with the `server-side-fallback-2026-07-01` beta and have the API retry refusals on another model. The Microsoft Foundry traffic needs a different path, since that platform has no server-side fallback and rejects the parameter with a 400 error. For those requests, the retry has to happen in the application, through its own retry logic or through client-side fallback.